**Q: What can I actually do with files through the Claude API? I want the full list of operations before I design my wrapper class.**

The Claude Files API has five operations, so your wrapper needs five methods:

```
Upload File        POST    /v1/files
List Files         GET     /v1/files
Download File      GET     /v1/files/{file_id}/content
Get File Metadata  GET     /v1/files/{file_id}
Delete File        DELETE  /v1/files/{file_id}
```

Uploading and listing act on the collection at `/v1/files`. The other three target a single file, and `{file_id}` in those paths stands for that file's identifier. Downloading is the only operation whose path ends in `/content`.